**Briefing: the IronFlock plugin for Claude**

IronFlock is a plugin listed in the Claude marketplace on claude.com. Its job is to connect Claude to IronFlock in the cloud, and the listing names browser sign-in as the way that connection is made.

**What it covers**

Once Claude is connected, a user can work with five kinds of things in IronFlock:

1. devices
2. apps
3. alarms
4. logs
5. project data

The marketplace listing states this scope in one sentence: "Work with devices, apps, alarms, logs and project data."

**The companion plugin**

A second plugin, called IronFlock Appliance, can be added alongside the IronFlock plugin. It gives Claude a direct connection to a local installation of IronFlock. The listing describes IronFlock Appliance as optional, so it is an addition to the main plugin and not a requirement for the cloud connection.

**How the two names differ**

The two plugins have similar names but point to different places. The plugin named IronFlock reaches IronFlock in the cloud through browser sign-in. The plugin named IronFlock Appliance is the optional extra that reaches a local IronFlock installation directly.